The `user.*` family of events gives an application control of a Claude Managed Agents session (beta): these events start the work and steer it as it progresses. One member is `user.message`, whose `content` field is a list of blocks, each with a `type` and, for text, a `text` value. The Python SDK sends it to an existing `session` like this:

```python
client.beta.sessions.events.send(
    session.id,
    events=[
        {
            "type": "user.message",
            "content": [{"type": "text", "text": "Summarize the repo README"}],
        },
    ],
)
```